A developer inherits a nightly finance script at a logistics company. It pulls Claude spending and token usage with curl, and he wants to tidy it up by moving to SDK calls, but he can't find matching methods.

The script calls the Admin API's legacy usage and cost reports, `GET /v1/organizations/usage_report/messages` and `GET /v1/organizations/cost_report`. They are still supported, but they aren't in the SDKs. They are curl-only, meaning they are called with raw HTTP at `https://api.anthropic.com`.

A different API, the Usage and Cost Analytics API, is in current SDK releases under `client.beta.organization`, as `.analytics.usage` and `.analytics.cost`. It serves Claude Console and Claude Enterprise organizations alike. It's distinct from the legacy reports, so those accessors don't wrap his two endpoints. He can leave the raw HTTP calls in place, or, if he wants SDK methods, rewrite the script against the Usage and Cost Analytics API.